Copying the whole "who did it" block straight across seemed simplest to a developer at a language-tutoring app. Now the IP address and browser string sit nested beside the email, where the team's standard-format queries never look.

The block has to be split when Compliance API Security posture activities are mapped to OCSF 1.6.0, the Open Cybersecurity Schema Framework. Add `host` to `metadata.profiles`; it is the profile (an optional attribute set) that carries `actor`. Then, for a `user_actor` only, map `actor.user_id` to `actor.user.uid` and `actor.email_address` to `actor.user.email_addr`. The other two leave the `actor` object: `actor.ip_address` becomes `src_endpoint.ip`, and `actor.user_agent` becomes `http_request.user_agent`.

```json
{
  "metadata": { "profiles": ["host"] },
  "actor": {
    "user": { "uid": "user_01TuVwXyZaBcDeFgH2JkLmN4", "email_addr": "admin@example.com" }
  },
  "src_endpoint": { "ip": "192.0.2.34" },
  "http_request": { "user_agent": "ExampleBrowser/1.0" }
}
```